A marketing agency builds a preview pane for slide decks and briefs that employees attached to Claude chats. For certain PowerPoint uploads, the download will not open as slides, and what arrives is plain wording with no layout.

The cause is how claude.ai stored the attachment. Some uploads, including some Word, PowerPoint and PDF files, are kept as extracted text. For those chat attachments the Compliance API does not include the original file, and its file content endpoint returns the extracted text instead.

Only some uploads of these formats are affected, so the file extension alone does not tell the developer what the endpoint will send. The preview pane needs a text view for these cases, and it should not promise users a faithful copy of the deck. Like the other content endpoints, the file content endpoint serves Claude Enterprise data only.